Before editing one line in Anthropic's Rust client library, a freelance developer needs to know whether a person or the code generator wrote it.

The CLAUDE.md of anthropics/anthropic-sdk-rust gives a procedure. A commit that the generator produced carries a `Stainless-Generated-From: <sha>` trailer, and a hand-written commit has none. The SHA is the generator's own output for that commit, with no hand-written code in it. He finds the latest SHA, fetches it, and compares his file against it:

```sh
git log -1 --grep='^Stainless-Generated-From: ' --format='%(trailers:key=Stainless-Generated-From,valueonly)'
git fetch origin <sha>
git diff <sha> -- <path>
```

Lines that appear only on his side are hand-written. If the line he wants to change is in the generated commit, the fix probably belongs in the generator.